Two return addresses are sometimes needed for signing in with Claude (beta): one in your product and one on your connector's authorization server. You enter one of them in the Claude Console's creation form. The second goes on the app's **Settings** tab, confirmed with **Save changes**. Each address tells the browser where to go back to after sign-in, and the form's field for it is **Redirect URI**.